`organization_id` selects whose Access Transparency transparency log (beta) a Compliance API request reads, and each request reads only one. A parent-organization key has to send it every time, naming one enrolled child organization. An organization-level key may leave it out, and if it sends the parameter, the value must be its own organization. Both the `org_...` tagged ID and the organization UUID are accepted. A malformed value returns `400`, as does a parent-key request without it.

```bash
curl --fail-with-body -sS \
  "https://api.anthropic.com/v1/compliance/transparency_log/checkpoint?organization_id=$CHILD_ORG_UUID" \
  -H "x-api-key: $ANTHROPIC_COMPLIANCE_ACCESS_KEY" \
  -H "anthropic-version: 2026-10-21"
```